**C# property name for filtering session events**

*I found a Python snippet that limits a Managed Agents session's past events by type. I'm in C#, and a colleague wants to try it with curl. Same name everywhere?*

The filter exists in each interface, but the spelling follows each one's conventions. When listing past events for a Claude Managed Agents (beta) session, the names are:

| Interface | Filter name |
|---|---|
| Python SDK | `types` |
| C# | `Types` |
| Go | `Types` |
| curl | `types[]` |
| CLI | `--type` |

So your C# code sets `Types`, and your colleague's curl request uses `types[]`, brackets included. Watch the CLI form, which is singular. The values are event type strings such as `agent.tool_use`, and only events of those types come back.